Two engineers at a small market research startup want their agent to survey many sources on a product category by farming the work out to many other agents in stages. One of them assumes that this capability must be limited to selected customers and starts drafting a request for access.

The request is unnecessary. The capability is dynamic workflows in Claude Managed Agents, where an agent runs many agents in phases as a background workflow run, and it is on for every team.

What remains is configuring their own agent. They enable workflows in its `multiagent` setting:

```
multiagent: {type: "multiagent_20261001", workflows: {type: "enabled"}}
```

Then they give the system prompt a line that tells the agent when to start a run. If the agent already exists, they update it with `POST /v1/agents/{id}` and do not create a second one.